`response.content` in the Anthropic Python SDK is a sequence of blocks, and `block.type` tells them apart. A block of type `"thinking"` holds its text in `block.thinking`, while a block of type `"text"` holds the answer in `block.text`. Looping over the blocks reads both parts of a Claude API response that used extended thinking.

```python
for block in response.content:
    if block.type == "thinking":
        print(f"Thinking: {block.thinking}")
    elif block.type == "text":
        print(f"Response: {block.text}")
```